**The life of a tool result under `clear_tool_uses_20250919`**

Follow a single web search result through a conversation on the Claude API. The request below, written with the Anthropic Python SDK (`client` is an SDK client), turns on tool result clearing. This strategy is part of context editing, a beta feature that requires the header `context-management-2025-06-27`; its sibling strategy for thinking blocks is named `clear_thinking_20251015`.

```python
response = client.beta.messages.create(
    model="claude-opus-5-6",
    max_tokens=4096,
    messages=[{"role": "user", "content": "Find recent coverage of battery recycling"}],
    tools=[{"type": "web_search_20250305", "name": "web_search"}],
    betas=["context-management-2025-06-27"],
    context_management={"edits": [{"type": "clear_tool_uses_20250919"}]},
)
```

*Arrival.* The result enters the history and Claude processes it. After that, like old file contents, it is no longer needed.

*Waiting.* The strategy activates when the conversation context grows beyond the configured threshold.

*Removal.* The API then clears tool results chronologically, oldest first, so an early search is among the first to go.

*What remains.* Placeholder text takes the result's position and tells Claude that it was removed. The tool call that produced it, meaning the tool use parameters, stays by default. Setting `clear_tool_inputs` to `true` clears calls along with results.

*A different path.* With async tools, an application can answer a call with `status: "running"`. The strategy never clears such a call, and it never clears any of its results, even once the call has ended. Those tokens stay in the prompt. The strategy also leaves that call out when counting for `keep` or for a `trigger` in `tool_uses`.